A video production tool lets Claude request a file lookup and a long render in the same reply. The lookup finishes immediately, while the render takes ages. Since the results for one turn belong together in the next user message, the developer holds everything back until the render completes.

Async tools, an optional Claude API feature for slow custom tools, fit this case. A `tool_result` block is the application's answer to one tool call, and with async tools that block in the next user message can have `status: "running"`. The tool's output is then sent in later messages.

For the video product, the next user message still answers both calls, each matched by `tool_use_id`. The lookup's block holds its finished result, and the render's block is marked `status: "running"`. The render's output follows in later messages, so the application no longer has to delay its reply until the render is done.